**Code conventions in claude-code-action**

The claude-code-action repository, which holds Claude Code Action, records its code conventions in CLAUDE.md. It uses `moduleResolution: "bundler"`, so imports don't need `.js` extensions. GitHub API calls should use the retry logic in `src/utils/retry.ts`. MCP servers are installed automatically at runtime, and they go to this location:

```
~/.claude/mcp/github-{type}-server/
```